A setting's default can change in a Claude organization with no trace in the Compliance API Activity Feed, because a default changed by Anthropic generates no activity. Only changes that a person saves are logged. An admin who modifies the retention policy, for instance, leaves a `data_retention_periods` update, and the activity that carries it is `claude_organization_settings_updated`. Since the feed omits default changes, the current value of a setting is obtained from a separate endpoint, Get effective organization settings.